**Q: How do I get whatever I type after `/my-skill` into the skill's instructions in Claude Code? And what happens if I forget to put a placeholder in?**

Write `$ARGUMENTS` in the body of `SKILL.md`. When the skill is invoked, Claude Code replaces it with the entire argument string exactly as you typed it.

```yaml
---
name: explain
description: Explain a part of the codebase
---

Explain this part of the project: $ARGUMENTS
```

Running `/explain the login flow` gives Claude `Explain this part of the project: the login flow`.

Forgetting the placeholder doesn't lose your input. When no placeholder receives an argument, Claude Code appends the arguments to the skill content in the form `ARGUMENTS: <value>`, which here would be `ARGUMENTS: the login flow`.